**Q: My Atlas cluster is up. What should the database and collection be called for the Claude Cookbook RAG chatbot with MongoDB?**

Name the database `tech_news` and the collection `hacker_noon_tech_news`. For the March 2024 tutorial, you create both in MongoDB Atlas by opening the cluster page and clicking "+ Create Database". A collection is the container that holds the records, in this case the tech news articles that the chatbot searches. The notebook's Python code refers to the same two names:

```python
DB_NAME = "tech_news"
COLLECTION_NAME = "hacker_noon_tech_news"
```

Matching them exactly means the code points at the database and collection you created.